Limiting the network of a cloud environment in Claude Managed Agents (beta) does not have to rule out package managers or MCP servers, since each has its own switch. A Java developer permits package managers by calling `.allowPackageManagers(true)` and permits MCP servers by calling `.allowMcpServers(true)`:

```java
BetaCloudConfigParams.builder()
    .networking(BetaLimitedNetworkParams.builder()
        .allowPackageManagers(true)
        .allowMcpServers(true)
        .build())
    .build()
```

Both switches are on the builder of the Anthropic Java SDK class for limited networking, `BetaLimitedNetworkParams`.